Having Claude know how a person likes to work from the very first conversation is the outcome promised by one listing in the Claude marketplace on claude.com. The stated route is to carry over the memories and preferences that the person has in ChatGPT and other assistants. The product making that claim is Configure, listed as the Configure Memory plugin.